To keep her repository tidy, Lena, who maintains an open-source library, moved her automatic actions for Claude into a file of their own. She had seen a plugin organized that way. Since the move, none of the actions run.

Claude Code has no standalone hooks file for project or user configuration. Hooks, the actions configured to fire on events such as a tool call, must be defined under the `"hooks"` key in `settings.json`. Defined in a separate file, they never fire. The layout that Lena copied is an exception: only plugins load a separate `hooks/hooks.json`.

She should move the definitions back under `"hooks"` in the project's `.claude/settings.json`, or in `~/.claude/settings.json` for her user configuration. The edit takes effect in the running session after a brief delay, and `/hooks` shows whether the hooks are active.